`paging-log.md`, the log of page and no-page decisions in Anthropic's On-Call Kit (anthropics/oncall-kit), feeds two other parts of the kit. First, it is the tuning data for alert-gardening, the kit's term for post-incident rule proposals. Second, it supplies the on-call-health and intake-health numbers that appear in the handoff. Both uses are stated in the comment at the top of the file's template, `templates/paging-log.md`.